Meetings and attendees, sent emails and their recipients, recent documents and collaborators, and recent chat messages, channels and DMs can all add context beyond what a task list reveals. Collecting them takes longer, so the user chooses whether to do it or to add context later. Claude pulls this data from whichever MCP sources (connected calendar, email, document and chat tools) are available. The offer, called the comprehensive scan, follows task-list decoding in the `start` skill of Anthropic's productivity plugin.